**`clear_thinking_20251015` on a message thread**

`clear_thinking_20251015` with `keep: "all"` is the only context editing that message threads support. Message threads are a beta feature of the Claude Messages API (header `message-threads-2026-08-12`) that keeps a conversation on the server through the `thread` parameter. A request with `thread` returns a 400 error if it uses `clear_thinking_20251015` with another `keep` value or without `keep`. It also returns a 400 error if it uses the `clear_tool_uses_20250919` edit.